**How to swap a tester when a Linked billing app's list is full**

An app using Linked billing (a Claude API beta that charges requests to an organization linked by a customer) admits only its named test users before it goes live. The **Test users** list holds at most 10 people. A place on another app's list doesn't help an eleventh person, because each app has its own list. To bring someone new in, free a slot first.

1. **Pick the person to remove, and look at what they approved.** Removing a test user ends every connection to the app that they approved. If the app is live and a change is in review, one of those could be a connection to a customer's organization.
2. **Clear the Settings tab.** Open the app from the OAuth apps page in the Claude Console. If **Settings** has pending edits, click **Save changes** or **Discard**, because the Console blocks removal of a saved test user until you do.
3. **Remove the address.** Take it off the **Test users** list and click **Remove** when asked. This step needs no **Save changes**.
4. **Expect refusals.** New requests billing the disconnected organizations typically stop within about 10 seconds, with `user_profile_billing_not_authorized`. A request that presents an ended connection's access token can get `401 authentication_error` instead.
5. **Confirm the newcomer's address.** It must be the email address of their Claude account, character for character apart from letter case. `name+test@example.com` and `name@example.com` are treated as different addresses.
6. **Add and save.** Enter the address in the list under **Who can link**, click **Add**, and then click **Save changes**, which additions require.